The setup's roles are principals in your own AWS account, created for customer-owned Amazon S3 storage under Enterprise Frontier Safeguards (EFS), a beta feature. Anthropic's `sts:AssumeRole` and `sts:SetSourceIdentity` calls go only to these roles, in the account that holds your bucket. The setup files grant Anthropic's callers nothing beyond that. After those calls, whatever Anthropic does in Amazon S3 and AWS KMS runs as the setup's roles.